# Worked example: two teams, two collectors, one Claude API organization

An organization has a platform team that wants OpenTelemetry spans from all Claude API workspaces, and a search team that wants spans from its own two workspaces in its own collector. Telemetry destinations, created with the beta endpoint `POST /v1/organizations/telemetry_destinations`, handle both, because each one pairs an OTLP/HTTP endpoint and its headers with a span content setting and a workspace scope.

The platform team registers:

```json
{
  "endpoint_url": "https://gateway.example.com",
  "workspaces": { "type": "all" },
  "display_name": "Platform"
}
```

The `all` form accepts no `workspace_ids`. The search team instead picks the form of `workspaces` that covers only the workspaces on a list. A third form, covering everything except a list, was also available.

Both destinations start out `enabled`. Neither request set `traces`, so `traces.enabled` is true and `content_mode` is `metadata_only`. Spans from a search workspace now reach both collectors, since a workspace's spans go to every enabled destination covering it.

Later the search team takes its collector down and sends an update that sets `state` to `disabled`. The state's read-only `reason` shows `caller`, which separates this case from the API's own reasons: `sustained_failure`, `invalid_address` and `redirect`. Nothing is delivered to that destination while it is disabled, and spans from that period are not sent to it afterward. It still occupies one of the organization's 10 destination slots.

If the search team ever updates its destination to `all`, its workspace list is emptied.